**Defining a cloud environment for Managed Agents in a repo**

To keep a Managed Agents environment in version control, take the body that would be sent to create it and save it as YAML. A cloud environment with `limited` networking and package managers allowed needs two lines:

```yaml
name: summarizer-env
config: {type: cloud, networking: {type: limited, allow_package_managers: true}}
```

Placed at a path like `environments/cloud.yaml`, this becomes an environment file that `ant apply`, part of Anthropic's `ant` CLI from the required version 2.18.0 onward, creates or updates.